**What `private_key_jwt` sends to the identity provider**

With `oidc.token_endpoint_auth_method: private_key_jwt` (Claude Code v2.1.284 or later on the gateway server), the Claude apps gateway sends no secret. It authenticates to the token endpoint of the identity provider (IdP) with a short-lived JWT, signed with RS256 using the certificate's private key. This happens when a developer signs in and each time the gateway refreshes their session. The JWT names the certificate through `x5t` and `x5t#S256` thumbprint headers rather than a `kid`, so the IdP must be able to find the registered certificate by thumbprint.